A trade journalist writing about AI companies gets curious about a simple thing: when the maker of a model needs an automated agent for its own customer service, whose product does it pick?

Anthropic, the company behind Claude, chose Fin as its customer service AI agent. Fin is built by Intercom, the customer service software company, and is itself powered by Claude, so each firm uses the other's product. Anthropic's case study on Intercom calls this choice the strongest validation of Intercom's approach.

The journalist would also find a quotable explanation there. Mike Krieger, identified in the case study as Chief Product Officer at Anthropic, described the Intercom relationship as his "favorite kind of partnership" because it is based on "experimentation and evaluation."